**Fast mode, effort and thinking as tuning options**

Fast mode, effort and thinking are all available on Claude Models on Google Cloud (Anthropic managed), the Claude API run by Anthropic and reached through a Google Cloud project. Thinking comes in adaptive, extended, interleaved and preserved forms, and turning thinking off is supported. Task budgets, per-message effort, progress updates and thinking titles are in beta. Availability on the offering doesn't settle which models support a feature; the Availability section of the feature's page states that.